**One error message, two different fixes**

`required variable CMA_PG_USER is missing a value` is all that a veterinary-clinic software developer sees when `docker compose up` quits. She is setting up self-hosted Claude Managed Agents with Docker Compose to try an appointment-reminder agent, and a colleague who hit the same message during an upgrade warns her against editing anything.

The right move depends on whether the stack is new. Hers is a fresh install, so she adds this line to `.env`:

```text
CMA_PG_USER=cma_server
```

Then she starts the stack again:

```bash
docker compose up --build -d
```

Her colleague's caution applies to his own case. Someone upgrading an existing stack should not add the line, and should instead follow Anthropic's documented upgrade fix for a missing `CMA_PG_USER`.